Noise bar measurement comes before the first probe of a Claude model × effort cost walk, the search that tests model and effort pairings (cells) for a cheaper one that holds quality. There are two ways to get the number: run the incumbent configuration repeatedly, or compute pass@k over results files that already exist. The figure shows how far scores vary between identical runs, and it feeds both the margin on the quality floor and the rule for promoting a cell.